A maintainer of a Model Context Protocol (MCP) add-on has write access to its repository and a pull request ready that relocates the specification folder. He could merge it himself and asks whether anyone else has to sign off.

A Core Maintainer has to approve it. SEP-3392 (Extension Lifecycle, a Final MCP process proposal created 2026-09-25) shows an extension's maturity stage through its directory, such as `specification/beta/` or `specification/stable/`. Renaming a repository needs administrator access, but moving a directory needs only write access, so the SEP adds an approval step.

The Extension Maintainers, who look after the extension, carry out the move. A Core Maintainer approves the pull request that brings the specification into `specification/beta/` or `specification/stable/`. This keeps an extension from showing a stage that no SEP, MCP's formal proposal document, has granted.